**Q: To drop one label from a Jira Cloud issue I have to resend the whole label list, don't I? Also, how do deleting and archiving work?**

You don't have to resend the list. `PUT /rest/api/3/issue/{keyOrId}` accepts `{"fields":{...}}` to set values, `{"update":{...}}` for operations such as add and remove, or both. It returns `204` on success.

```json
{"update":{"labels":[{"add":"x"},{"remove":"y"}]}}
```

The `jira-api` skill's endpoint reference in Anthropic's anthropics/claude-tag-plugins repository lists deletion and archiving separately. `DELETE /rest/api/3/issue/{keyOrId}` deletes an issue and needs the parameter `deleteSubtasks=true` if the issue has subtasks. `PUT /rest/api/3/issue/archive` archives issues named in a body like `{"issueIdsOrKeys":["PROJ-1"]}`, and archiving is a Premium feature.